Preparing an organization for teams of humans and AI agents is a topic with its own material on Claude Academy. Learners get an organizational checklist and a lesson on some practical ways to get started. Both belong to the coverage of getting an organization ready in the course "Building effective human-agent teams (beta)", which carries a beta label.